`web_search` and `web_fetch`, when enabled in a Claude Managed Agents session, can be restricted from three places. The first is the tool's own `configs` entry, which holds either `allowed_domains` or `blocked_domains`. The second is the environment's `allowed_hosts`, which counts only when the environment uses `limited` networking. The third is the organization's domain restrictions, part of the web search and web fetch settings on the Claude Console's Capabilities page. `unrestricted` networking and self-hosted environments contribute no limit of their own on these two tools.